A university lecturer preparing a debate on automated hiring needs a clearly stated case from someone who believes it improves the process for people. Elena Luneva, Chief Product Officer at Braintrust, an AI-powered recruiting platform that uses Claude, made that case in Anthropic's case study of the company. She argued: "AI is actually making things more human. You get rid of the fluff, the box-checking, the vanilla questions and recruiters can focus on finding the right person for the job." On bias, she claimed: "With LLMs or AIs, there's no bias from past experiences, so you get built-in diversity by seeing previously unseen candidates." LLMs are large language models. Both statements are Luneva's views on AI's potential in recruiting, and the lecturer should present them as her position.